**Q: How bad was Lyft's support backlog before it turned to Claude?**

Anthropic's case study on Lyft describes 2023 as a critical inflection point. Customer contacts to support were at an all-time high, expectations were rising, and the support experience wasn't keeping pace. Riders and drivers waited 30 to 40 minutes to connect with an agent. Once they got through, the agent was in some instances juggling three or four customers simultaneously and couldn't give any one person full attention. Elyse Hovanesian, Product Lead for AI in Support at Lyft, recalled: "We were in a really tough spot. Our customers were frustrated."